**Comparing the two Test-stage plays by their metrics**

Stage 4 (Test) of Anthropic's AI-native SDLC playbook contains two plays. The feedback loop gives Claude a way to verify its own work within a session. Continuous evals test the agent's configuration instead. The playbook calls evals "the AI-native equivalent of stage-gate QA": a suite that runs whenever that configuration changes and reports whether the agent still works to the same standard after a new model is swapped in or a prompt is rewritten. Some teams, it notes, may prefer running evals offline on a set cadence rather than on every change.

| | Feedback loop | Continuous evals |
|---|---|---|
| Leading indicators | First-pass CI success rate for agent-written changes | Eval pass rate over time; how long a production incident takes to become a permanent eval |
| Lagging indicators | Review time per PR; change failure rate | Regressions caught in CI compared with regressions found in production |
| Data from | CI system, PR metadata, incident tracker | The suite's report on every run, incident tracker |

For the feedback loop, the playbook states an expectation: review time should drop once the tests catch what reviewers previously caught.

The incident-to-eval measure follows from a rule about upkeep. Each production incident gets an eval, authored by the team that owned the incident, and that eval remains in the suite as a regression test. The playbook treats the suite as live for a further reason. As models improve, cases that once discriminated stop doing so, and new cases arising from ongoing monitoring must be added.